Diego reviews code for a logistics team whose MCP server gives Claude tools for tracking parcels. Two failure cases bother him. In one, a clear explanation comes back but looks like a normal answer. In the other, the call is marked as failed but gives no reason. He wants one rule that covers both.

The rule involves `isError`, a field included in each MCP tool result that is true when the tool failed. A failed result needs two things together:

1. `isError` set to true. Otherwise, the error message looks like a successful answer.
2. The error message. Otherwise, Claude has to guess what went wrong.

Each of Diego's cases is missing one of these. In version 2 of the MCP Python SDK, `raise ToolError("...")` supplies both, so he asks the team to report tool failures that way.